**In the claude-api skill's eval workflow, is pasting the results JSON acceptable, or a quick HTML page I write myself if the report won't build?**

Neither one. Results are shown through the built `report.html`, never as raw JSON. Building it takes `node` or `bun`. When the machine has neither, the deliverable becomes a markdown table computed from `results.jsonl`, the file of result rows. The table lists the case, its split, and the per-variant mean of the primary metric over repetitions whose status was ok, which are the same numbers `trajectory/scores.tsv` would hold. The trace file paths go along with the table. Hand-written HTML stays off limits even in that fallback.